**I already use Claude Code every day. I assumed Anthropic wants people to move their coding over to Claude Cowork now. True?**

Not according to Anthropic's own guidance. The Claude Cowork product guide, published June 5, 2026, includes a product matrix for understanding when to use which tool, and it keeps coding with Claude Code. The matrix assigns three tools to three kinds of work. Chat is for conversational drafting, Claude Code is for coding, and Claude Cowork is for cross-app knowledge work. So a programming task still points to Claude Code, while knowledge work that spans connected apps such as Slack and Google Drive points to Claude Cowork, Anthropic's knowledge work agent.